For high-volume, real-time tasks on the Claude Messages API, the model described as the fastest is `claude-haiku-5-5`. It is one of three Haiku identifiers listed for the request body's `model` field, which decides which model completes the prompt. The other two accepted Haiku values are `claude-haiku-4-5-20251001` and `claude-haiku-4-5`.

```json
{
  "max_tokens": 128,
  "messages": [{"role": "user", "content": "Hello there."}],
  "model": "claude-haiku-5-5"
}
```